**CARTO and Claude: an introduction**

CARTO appears in the Claude marketplace under the tagline "The Agentic GIS Platform". GIS is short for geographic information system. CARTO serves enterprise teams, and it brings them three kinds of capability: spatial analysis, visualization and geospatial application development. According to CARTO's listing, the Agentic GIS platform makes these capabilities available through the AI tools that an organization already uses.

Claude works with the platform through the CARTO MCP Server. With that server, Claude can carry out four kinds of work. It can run spatial analyses. It can create maps and edit them. It can build analytical workflows and run them. It can also display interactive maps directly in the conversation, so the map appears in the same place where the person and Claude are talking.

The queries behind this work run in the customer's own connected data warehouse or lakehouse. CARTO names six examples of such systems:

- BigQuery
- Snowflake
- Databricks
- Amazon Redshift
- Oracle
- PostgreSQL

The listing introduces these six with the words "such as", so they are examples of a connected warehouse or lakehouse. For a team whose connected system is Snowflake, a query made through the CARTO MCP Server runs in Snowflake. For a team connected to PostgreSQL, the query runs in PostgreSQL.